A network engineer runs Claude apps gateway in private subnets and keeps outbound paths to a minimum. The platform team is about to split Amazon Bedrock spend by developer and asks whether the network needs any change.

It may. That split uses the gateway's `assume_role` setting (gateway on Claude Code v2.1.281 or later), and with it the gateway calls AWS STS at request time to assume a role for each developer. The private subnets therefore need a path to `sts.<region>.amazonaws.com`. Two options provide it:

- A NAT gateway, such as the one in the example AWS deployment's prerequisites.
- An STS interface VPC endpoint that answers for that hostname.

For traffic planning, each active developer costs one STS call per hour per gateway replica. With 20 active developers and 2 replicas, that works out to 40 calls an hour.